Error 4709 is Zoom OAuth's "Redirect URI mismatch", which the zoom-oauth skill in the partner-built Zoom plugin (anthropics/knowledge-work-plugins) calls the most common OAuth error. The fix is to make the `redirect_uri` value match the app configuration exactly, including any trailing slash. The skill keeps a dedicated guide for it at `troubleshooting/redirect-uri-issues.md`.